**Q: I understood that creating a Managed Agents session on Amazon Bedrock never blocks on the sandbox, so the call succeeds whatever the sandbox does. Is that true for every session?**

No, that behavior belongs to sessions that have an `s3_mount` or `s3_object` resource. In a Claude Managed Agents session on Amazon Bedrock (beta API) with no S3 resource and no S3 skills folder, a `POST /anthropic/v1/sessions` request that includes `initial_events` (the user messages sent at creation) can wait for the sandbox, and it can fail if the sandbox does not start.

Code that creates such sessions with `initial_events` therefore has to handle a failed create request. With an `s3_mount` or `s3_object` resource, the request does not wait and the session is created even if the sandbox does not start.